**I used an AI coding assistant to help draft a fix for the MCP docs. I checked it over myself, so do I need to mention that?**

Yes, mention it. One of the ground rules of the Model Context Protocol (MCP) project is that contributors disclose any AI assistance. The rule says "any", so help with drafting a docs fix is covered even though you reviewed the result yourself. The same goes for AI help on other contributions, such as a specification fix or an SDK pull request. This disclosure duty is yours as the contributor. A separate MCP ground rule addresses AI agents themselves: they must follow `AGENTS.md` in the `modelcontextprotocol/modelcontextprotocol` repository, which limits when they can open issues and pull requests.